Five tools appear under the Tools heading of a Claude marketplace listing for workforce data, and they belong to the Hubstaff MCP server. Two of them begin with "list", namely `list_endpoints` and `list_organizations`. The other three are `call_endpoint`, `describe_endpoint` and `record_feedback`. The page that names these tools is claude.com/marketplace/plugins/hubstaff, where Hubstaff can be added to Claude.